# Worked example: tracking who saves the Claude Desktop configuration

Priya is the Primary Owner of an organization that deploys Claude Desktop through the Enterprise Admin Console. Three administrators edit the Claude Desktop configuration, and she wants an audit record of those saves. Her company also has two other organizations under the same parent organization.

She first exports the audit logs as a CSV file and finds invitations and role changes but no configuration saves. The export omits them, along with saves of permission policies and new API keys. The record that she needs is the Activity Feed, the Compliance API's audit record. It covers activity such as Claude sign-ins, a member's role change, and saves of the Claude Desktop configuration and permission policies.

Before enabling it, she checks what the Compliance API captures in the two other organizations, because a single switch starts recording in all organizations that share the parent. Then she sets it up:

1. She switches to the deployment's organization and opens **Organization settings > API** at https://claude.ai/admin-settings/api-access.
2. She turns on the **Compliance API** switch.
3. She creates a key with the `read:compliance_activities` scope.

An administrator saved a permission policy on Monday, and Priya turned on the switch on Wednesday. Monday's save is in neither the export nor the feed, since the feed's recording of these changes begins when the Primary Owner turns on the switch. A save made on Thursday is in the Activity Feed.